Claude Managed Agents (beta) has a zero data retention (ZDR) status of not eligible. The one exception is self-hosted Managed Agents under Legacy ZDR. Sessions in Managed Agents are stateful resources, and a session's transcript remains stored until you delete it. An application bound by ZDR requirements therefore cannot rely on the feature outside that self-hosted Legacy ZDR case.